Leaving all preparation until approval arrives can stall a company at setup. To turn on Enterprise Frontier Safeguards (EFS), Anthropic's beta program, for Claude requests sent through a vendor, the company has to accept the terms and also confirm a set of conditions that may take a while to satisfy. The wait for Anthropic's decision is the time to start on them, if EFS is what the company intends to use. These conditions are the EFS program requirements.